Typing `/` in Claude Code opens the command menu. A command is any input that starts with a slash, such as `/clear`, `/compact`, or `/model`. Entered on an empty prompt, `/` shows every command available in your setup, including custom ones, plugin ones, and those provided through MCP (Model Context Protocol). A few built-in commands vary by platform and plan. Shortcuts also differ slightly by terminal and IDE, and `?` lists the exact ones.